With a free lunch hour and no experience of language model APIs, a web developer at a beekeepers' cooperative wants to prove one thing: that her code can send a hive inspection note to Claude and get text back. A full design can wait until she has seen a single request succeed.

The Claude Platform Quickstart is written for that goal. It is at https://platform.claude.com/docs/en/get-started and teaches how to make a first Claude API call in minutes. She follows it, then swaps in one of her inspection notes as the input. If she is unsure which model to use, Claude Opus 5.6 (`claude-opus-5-6`) is the recommended start for most workloads. An organization that uses zero data retention should check the data retention requirements before choosing that model.